`COMPUTED_ADDRESS` is a pattern in Claude Code's privacy mod that counts as the user's email address when a word declaring who is calling, such as `User-Agent`, is beside it on its own line. It covers `git config user.email` in its usual spellings, unless given a value to set, along with `$GIT_AUTHOR_EMAIL` and `$GIT_COMMITTER_EMAIL`. It also covers the names of the two variables that can hold the address in a cloud session, however the line reads them: `CLAUDE_CODE_USER_EMAIL` and `CCR_SESSION_ACCOUNT_EMAIL`. The account's address itself counts with a word anywhere in the text.